**`/monday-brief` and `/close-month`**

`/monday-brief` and `/close-month` are two commands in the Claude for Small Business plugin for running the business.

```
/monday-brief
/close-month
```

The first gathers cash, sales, pipeline, the owner's calendar, and the one thing that most needs the owner, and places them on one page. The second reconciles the books against the business's payment processors and writes the close packet for the accountant.